Dmitri is training two junior staff at a small advertising agency and wants a one-page map of everything they get when they install the agency's new search ads tool in Claude.

For Windsor.ai for Search Ads, a Claude marketplace plugin from Windsor.ai, the contents fall into three groups alongside its connector. There are five skills: `google-ads`, `microsoft-ads`, `search-ads-get-started`, `search-ads-insights` and `search-ads-manage`. There are four slash commands, each starting with a slash: `/campaign-report`, `/pacing`, `/search-terms` and `/wasted-spend`. And there is one agent, `search-ads-analyst`, intended for multi-step work. Dmitri can teach them in that order: setup with `search-ads-get-started`, reading results with `search-ads-insights` and the reporting commands, then confirmed changes with `search-ads-manage`. Taken together, these pieces cover Google Ads, Microsoft Ads (Bing Ads) and Yahoo! JAPAN Ads.